An e-learning company is tidying the model IDs across its quiz generator, essay feedback tool and hint bot. Its developer wants to know which models work with prioritized handling before editing the configuration.

That handling comes from service tiers on the Claude API, a legacy feature controlled by the Messages API `service_tier` parameter. The supported models are:

- `claude-fable-5`
- `claude-opus-4-8`
- `claude-opus-4-7`
- `claude-opus-4-6`
- `claude-opus-4-5-20251101`
- `claude-sonnet-4-6`
- `claude-haiku-4-5-20251001`

Claude Opus 4.5 and Claude Haiku 4.5 carry date suffixes in these IDs, while the other five do not. Being on the list is not enough to get Priority Tier, the tier prioritized over all other requests. The company also needs an existing commitment, which covers a specific model version and can no longer be purchased.